**Status looks fine, yet a feature reads `inactive`**

*Terse question:* EFS customer isn't `rejected`. A feature we use is `inactive`. Isn't status the whole picture?

*Answer:* No. For a platform's Enterprise Frontier Safeguards (EFS) customers, status information comes in three parts: status values, features, and the change event. The status value sits in `programs.efs.status` on the user profile, and `rejected` means moving that customer's traffic off EFS. Features are read as well: if one you rely on is `inactive` and you didn't remove the eligibility mark, ask your Anthropic account team. The change event, `user_profile.program_status_updated`, arrives through organization webhooks, which exist only on Claude Platform. It misses some changes, so keep scheduled checks. Customers on zero data retention (ZDR) instead of EFS follow the rules for stopping ZDR in place of the `rejected` and `inactive` steps.